**Skill evaluations as the source of truth**

Skill evaluations are the source of truth for measuring how effective an Agent Skill is. An Agent Skill is a `SKILL.md` file, plus optional extra files, that Claude reads when it becomes relevant, and an evaluation pairs a task with a description of the expected behavior. One limit matters for planning: there is currently no built-in way to run these evaluations. Developers can create their own evaluation system for running them.